Washers and dryers across a laundromat chain report their status to a server that only the company's own network can reach. The developer wants Claude to read it, and the store managers ask whether they can use it from claude.ai too.

An MCP tunnel on Claude Platform, a research preview feature, connects a workspace to private Model Context Protocol (MCP) servers. Two surfaces can use it: Claude Managed Agents and the Messages API. Neither reaches the server until the tunnel is active, which takes two things: an active CA certificate, and a connected tunnel stack (cloudflared and Anthropic's proxy, running inside the chain's network).

The managers need something else. A tunnel created through the Claude Console is not available as a connector in claude.ai. Using the same servers there requires a separate MCP tunnel in Claude Enterprise, which has its own network requirements and security model.